**A 1M token context window at Claude Fable 5's price**

Long-running agentic coding, research, and knowledge work were the stated targets of a model released on September 1, 2026 at $10 / $50 USD per million tokens, matching what Claude Fable 5 cost. It came with 128k max output tokens, a default 1M token context window, and adaptive thinking that is always on. That model is Claude Fable 5.1, requested as `claude-fable-5-1`. Participants in Project Glasswing received a second model the same day with identical limits and pricing: Claude Mythos 5.1, ID `claude-mythos-5-1`.